# Decision guide: reading results and failures in the single-agent-loop-kit support-desk example

The support-desk example in anthropics/single-agent-loop-kit runs its tasks through `evals/run_eval.py`. Find the situation that matches what you see.

**`pip install anthropic` is refused.** This happens with Homebrew's Python and most recent Linux system Pythons when the install is bare. Create a virtual environment first:

```bash
python3 -m venv .venv
source .venv/bin/activate
pip install anthropic
```

**A task's line ends in `pass` or `FAIL`.** Either word means that the model answered.

**A line contains `ERROR`.** The call did not go through, and the message gives the reason. Fix it before continuing.

**The error is `APIConnectionError`.** The request never left your machine. A firewall, a proxy or Claude Code's sandbox is blocking `api.anthropic.com`. When Claude Code runs with sandboxing on, allow that host, or the eval runs it launches will fail in the same way.

**You have no `ANTHROPIC_API_KEY` to export.** Any credential that the Anthropic SDK can find is accepted instead. `KIT_MODEL` still has to be set to the id of the Claude model you use.

**You are choosing where to start Claude Code.** Run `claude` in the terminal where the virtual environment is active and the two variables are exported, so that its eval runs see them.

**You changed the app and an offline run (`KIT_MODEL=fake`) went through cleanly.** That result covers the old paths only. The offline stand-in model obeys keyword rules made for the app as shipped and cannot select a newly added tool or route. The runbook's method for trying a new path before a paid run is unit tests with a scripted model.